Bringing a dbt project into Apache Airflow can be done with Astronomer Cosmos through a request such as "Set up a dbt project with Cosmos in my Airflow environment". The Claude marketplace plugin that handles this, with support for several parsing strategies and execution modes, is named Data Engineering.